**Q: I work on fine-tuned models, and I remember reading that SK Telecom's telecom-tuned model cut bad answers by around two-thirds against the base model. Do I have that right?**

You do. Anthropic's case study on SK Telecom (SKT) reports that the proportion of low-quality responses in SKT's Telco fine-tuned model decreased by 68% compared to the base model. The measure is the share of responses that were low quality, and the baseline is the base model, not human agents. This figure is separate from the two other headline results SKT achieved with Claude in Amazon Bedrock: a 34% increase in human agents' quality rating of in-call responses, and post-call response quality of approximately 89% of that of human agents.